Fixing the Claude Messages API 400 error ``a `tool_result` that holds a `tool_reference` block`` depends on which async result has the blocks. For a progress update, remove them, and remove the result too if nothing else is in it. If the `user` message ends up empty, don't send the request; send the call's next result when it's ready. For a late result that ends the call, remove the blocks, and if no `content` remains, add short text saying how the call ended.